**Q: I opened a teammate's session in Claude Code and typed `/model`, and it wouldn't run. Then `/compact` asked me to confirm. What's going on?**

You're viewing an in-process teammate, one that runs inside the main terminal as part of an experimental agent team. In that view, input is split: plain text and skills go to the teammate, while built-in commands go to the lead's session, which is the main session coordinating the team.

Claude Code adds safeguards because of that routing. `/compact`, `/clear`, and `/rewind` would act on the lead's conversation, so you're asked to confirm before one of them runs from this view. `/model` and `/fast` would set the lead's model and fast mode, so they don't run from a teammate's view at all.